**To get a longer-lived Claude cache entry in PHP, I assume I swap `ephemeral` for some other type?**

Keep the type. In the Anthropic PHP SDK, the prompt cache marker value is `['type' => 'ephemeral']`, and the one-hour variant uses that same type with an extra key. Adding `'ttl' => '1h'` sets the time to live (TTL), meaning how long the cached prompt lasts, to one hour:

```php
system: [
    [
        'type' => 'text',
        'text' => $longSystemPrompt,
        'cacheControl' => ['type' => 'ephemeral', 'ttl' => '1h'],
    ],
],
```

This fragment goes inside `$client->messages->create(...)`, with `cacheControl` on the last system text block. To check for hits afterwards, read `$message->usage->cacheCreationInputTokens` and `$message->usage->cacheReadInputTokens` on the returned message.